Anyone estimating how much repeated context will cost on the Claude API should avoid applying one savings percentage across every model. A figure that is right for one Claude model can be wrong for another, so the calculation needs the rate of the specific model in use. The quantity that varies is the price of a cache read, which is what a later request pays for the cached portion under prompt caching.